**API and warm-pool preflight checks in `cma-dispatcher`**

The first two preflight checks of `cma-dispatcher`, the Kubernetes dispatcher for CMA sessions, look at the cluster's APIs and the warm pool. On the claim path, `agents.x-k8s.io/<version>` must serve `sandboxes`, and `extensions.agents.x-k8s.io/<version>` must serve `sandboxclaims`, `sandboxtemplates` and `sandboxwarmpools`. The SandboxWarmPool's `sandboxTemplateRef` must name the SandboxTemplate that later checks inspect, because session pods come from the pool's template. On the direct path, which creates Sandboxes without claims, only `sandboxes` and `sandboxtemplates` are required and the warm-pool check is dropped.